Telling a good repetition from a failed one in a hillclimb `state.json` (claude-api skill, schema v2) comes down to whether a marker is present. Successful repetitions have no marker, so `'ok'` is never written out. Repetitions that ended otherwise, for instance by being truncated, carry the marker and have `{}` for their scores. The marker is the `status` string on `RepResult`. The first record below succeeded and the second did not.

```json
[
  { "scores": { "correct": 1 } },
  { "status": "truncated", "scores": {} }
]
```